Two things are saved per reader in a book-club discussion companion: a backup transcript and the identifier to continue from. After a marathon discussion is restarted from a recap, both still describe the old conversation.

The companion uses message threads, append-only conversations stored by the API, with threshold compaction (beta headers `message-threads-2026-08-12` and `compact-2026-01-12`) on Claude in Microsoft Foundry. Once a new thread has been created from the summary, both records need updating.

The identifier becomes the `id` of the new thread's first response. The response that delivered the `compaction` block was never stored, so continuing from its `id` returns 404.

The transcript now starts at the `assistant` message that holds the `compaction` block. If a later request returns a 404 error, the app replays from that message, and it keeps sending the `compact_20260112` edit with `pause_after_compaction` set to `true`.